**Which request headers should my proxy pass through so that I can still verify Anthropic's organization webhook events?**

Keep these three, which every delivery carries:

- `webhook-id`
- `webhook-timestamp`
- `webhook-signature`

Deliveries in the organization webhooks beta on the Claude API follow the Standard Webhooks specification, so any Standard Webhooks library can do the verification. Use it with the endpoint's signing secret, the `whsec_`-prefixed value returned when you create the endpoint or replace its secret. Check the signature before you trust the event or act on its contents. If you later replace the secret, the old one stops working at once, and your verification code needs the new value right away.